**Q: As I read it, plugin-dev's deploy example with inline comments only warns about a production deploy from the wrong branch and asks you to confirm. Have I got that right?**

Yes. That example illustrates the "inline explanations" pattern in the plugin-dev plugin's command-development skill, where HTML comments beside the steps of a Claude Code slash command say why each step exists. The comments explain that the branch check prevents deploying from the wrong branch and that tests guard against deploying broken code. When the target in `$1`, the first argument, is production and the branch isn't main, the command shows a warning and asks for confirmation:

```markdown
<!-- We check branch status to prevent deploying from wrong branch -->
Current branch: !`git branch --show-current`

<!-- Production deploys must come from main/master -->
if [ "$1" = "production" ] && [ "$(git branch --show-current)" != "main" ]; then
  ⚠️  WARNING: Not on main branch for production deploy
  This is unusual. Confirm this is intentional.
fi

<!-- Test status ensures we don't deploy broken code -->
Running tests: !`npm test`
```